**Wordsmith: a profile of a legal technology company built on Claude**

Wordsmith makes AI-powered legal technology for one kind of user: the in-house legal team, meaning lawyers who work inside a company and serve its other departments. Its software helps those teams with contract review, agreement drafting and system integration. Anthropic's customer case study on Wordsmith files the company under the legal industry, gives its size as small and its location as Europe, and names Claude Code as the product it uses.

The company was founded by its CEO, Ross McNairn, who was a lawyer before he became a CTO. Although Wordsmith is listed as a small company, the case study says it serves thousands of legal teams, ranging from Fortune 500 companies to leading technology firms. It also describes the customer base by how those organizations are listed: the platform serves organizations from major UK PLCs (public limited companies) to companies listed on NASDAQ. The platform has passed stringent security reviews, and one of them was an evaluation by Anthropic's own legal team.

Claude appears at Wordsmith in two places. It sits inside the product that customers use, and it is also part of how Wordsmith's engineers build that product. The engineering team adopted Claude Code extensively and dropped many licenses in favor of it. The case study credits this shift with a 20-30% improvement in developer velocity, which sped up feature development across the platform.